# Chapter section: two functions the event loop expects from you

A Rust program follows a Claude Managed Agents session (beta) by streaming its events over SSE (server-sent events) with the Anthropic Rust SDK. The streaming pattern calls two functions that are left to the developer: `approve` and `run_custom_tool`.

Both receive the same pair of arguments, the tool's name and the tool's input. The input is a `serde_json::Value`, so the project needs that crate:

```bash
cargo add serde_json
```

`run_custom_tool` carries out a custom tool call in your own code. In the loop its output is a `String`, which goes back to the session as an event. Here `UserEvent` is an alias for `BetaManagedAgentsEventParams`, and `send` is a closure that posts one event to the session:

```rust
let run = |id: &str, name: &str, input: &serde_json::Value| {
    let output: String = run_custom_tool(name, input);
    send(UserEvent::user_custom_tool_result(id, output))
};
```

`approve` does different work. Under the `auto` permission policy a tool call can pause for your approval, and `approve` returns the verdict. With `Decision` as an alias for `BetaManagedAgentsUserToolConfirmationResult`, a second closure delivers it:

```rust
let confirm = |id: &str, allowed: bool| {
    let decision = if allowed { Decision::Allow } else { Decision::Deny };
    send(UserEvent::user_tool_confirmation(id, decision))
};
// For a paused call:
confirm(&call.id, approve(&call.name, &call.input)).await?;
```

The verdict can be reached in two ways: `approve` asks a person, or it applies a rule that you wrote. Two limits apply to any implementation. When nobody is watching the run, it denies. And it never allows every paused call, which rules out a body that consists of `true`.